**Which version of a knowledge document was deleted**

After a knowledge document is deleted from a Claude Security scan project, a reviewer may want to know which version was current at that moment. The Claude Compliance API answers this on the `claude_security_knowledge_document_deleted` activity from `GET /v1/compliance/activities`, where a version ID like "memver_..." ties the deletion to the document's version history. That ID is stored in `previous_memory_version_id`. Because the field is optional, some deletion events lack it, namely those where the deleted version could not be confirmed.